# Scoping memo: which questions to settle before planning EFS workspaces

Three questions shape the layout for a company preparing to offer Enterprise Frontier Safeguards (EFS) to its customers. Answer them from the organization level down.

**Does any customer traffic include protected health information (PHI)?** If so, plan for two organizations in order to keep PHI out of EFS. The one you use now goes on carrying the PHI traffic and receives no EFS. A second one takes the traffic without PHI. It's set to **Customer use**, and your internal organization can't fill this role, because the two are separate. Check the Verification Portal: if it offers an organization for customer use, create or link the second organization there. If not, go to your Anthropic account team. EFS setup and customer onboarding happen in the second organization after you accept the terms.

**Which existing workspaces can be kept?** Sort the list into groups:

| Workspace | Outcome |
| --- | --- |
| On Legacy zero data retention (Legacy ZDR) | EFS can't be turned on, so create a new workspace. |
| Default Workspace | Excluded from turning on EFS. |
| Linked to one customer | Follow the rules for linked workspaces. |
| Any other | EFS can be turned on in place. |

**Which Access Transparency rules govern the plan?** Access Transparency is a Compliance API record of Anthropic personnel's access to your data. Companies offering EFS have workspace-level rules for it in the organization that carries customer traffic, and those rules hold on Claude Platform, Claude Platform on AWS, and Claude Models on Google Cloud (Anthropic managed). Wherever they disagree with the general Access Transparency rules, or with the Access Transparency check in the EFS guide, plan by the workspace-level rules.